Two different `id` values can describe the same sign-out in the Compliance API Activity Feed. The event is logged a single time for the parent organization and, from December 2026 on, logged again for each linked organization it concerns, with `organization_id` set to that linked organization. The same treatment covers sign-ins and certain setting changes. These repeated entries are called copies of an activity, and a copy's identifier differs from the original's because every copy is assigned a separate `id`.